A tool in Claude Tag that talks to `ghcr.io` can start failing after that host is added to a Bundle's allow rules through the beta Claude Tag API, which is for Claude Enterprise organizations only. The cause can be a stripped header. On certain Anthropic and GitHub hosts, an allow entry leads Agent Proxy, the proxy that applies a Bundle's domain entries, to take out a header Claude supplied on its own. The header in question is `Authorization`.